**`exclude_dynamic_sections` with `append` in the Python Agent SDK**

`"exclude_dynamic_sections": True` goes in the `system_prompt` dictionary of `ClaudeAgentOptions`, next to the `claude_code` preset and a shared `append` block. The pairing lets a fleet of agents reuse the same cached system prompt, since per-user context moves into the first user message. Claude may then follow auto memory guidance less consistently. The key requires `claude-agent-sdk` v0.1.58 or later.

```python
import asyncio

from claude_agent_sdk import query, ClaudeAgentOptions


async def main():
    async for message in query(
        prompt="Triage the open issues in this repo",
        options=ClaudeAgentOptions(
            system_prompt={
                "type": "preset",
                "preset": "claude_code",
                "append": "You operate Acme's internal triage workflow. Label issues by component and severity.",
                "exclude_dynamic_sections": True,
            },
        ),
    ):
        ...


asyncio.run(main())
```